**List RBAC Role Permissions: method and URL**

List RBAC Role Permissions is a Claude API endpoint that returns the permissions granted by one RBAC (role-based access control) Role. It is called with the HTTP method GET, and the role is identified by placing its ID in the URL path as the `rbac_role_id` path parameter:

```
GET https://api.anthropic.com/v1/organizations/rbac_roles/$RBAC_ROLE_ID/permissions
```

Here `$RBAC_ROLE_ID` stands for the ID of the role being inspected. The endpoint belongs to the RBAC Roles API, which is available to Claude Enterprise organizations only.